H&E slides from the TCGA database can be turned into granular insights that a user is able to query, according to Owkin's listing on the Claude marketplace. The agent credited with this transformation is called HistoPLUS, and it is currently powered by the Owkin connector, which can be added to Claude.